**Q: What happens if asset-comps runs out of budget halfway through researching competitors? Do I end up with nothing?**

You still move on to synthesis. The asset-comps skill in Anthropic's anthropics/life-sciences repository has a budget set in its SKILL.md. If that budget is reached during the Research phase, the skill tells Claude to stop and record under `gaps` each competitor still short of the coverage that its threat level requires. Claude is then to show the summary and go on to Phase 3 without waiting, setting:

```
current_phase="synthesis"
```

This applies on any run, attended or not. The skill gives its reasoning in one sentence: "A map with stated gaps is worth more than research with no map".